# Reply to a teammate: trimming old tool results on two models

You asked whether our trimmer, which shortens old tool results in place, is safe on both routes of our Claude API agent: Claude Haiku 5.5 with thinking disabled, and Claude Fable 5.2. It needs different handling on each.

Shortening an earlier message is a history edit. Any `thinking` block we replay after that point fails the *prefix check*, the API's comparison of the current history with the one recorded in the block's `signature`.

On Claude Fable 5.2, and equally on Claude Mythos 5.2, we cannot leave `prefix_mismatch_behavior` out. Those models have no record-only mode, the mode in which a failure is merely listed as `thinking_mismatch_allowed`, so the failed check is a 400 on every account. If we go on replaying blocks that fail it, `"drop_block"` is the single setting that avoids the error.

That setting is out of reach on the Claude Haiku 5.5 route as configured. We send this, which the model accepts at effort `high` or below:

```json
{"thinking": {"type": "disabled"}}
```

Adding `block_binding` to that request is itself a 400, because `block_binding` needs `thinking: {"type": "adaptive"}`, and without it `drop_block` does not exist.

You suggested that disabled thinking makes the question moot. It doesn't, because Claude Haiku 5.5 still checks thinking blocks left in the history by earlier turns. An edited history sent with thinking disabled and only the beta header was observed to list `thinking_mismatch_allowed`.

While thinking stays disabled on Claude Haiku 5.5, we have two choices. We can stop editing and keep the history append-only, or the trimmer can strip every thinking block from the edited turn onward.